**Audit checklist: Claude Enterprise custom roles before the chat and Cowork deprecation date**

Use this list if your Claude Enterprise organization has a deprecation date for the separate chat and Cowork experience. It concerns members whose role is set to "Custom."

1. **Find the date.** It is in the email sent to your organization's admins.

2. **List the roles that rely on switches that are going away.** After the date, Cowork, Cowork in the cloud, and Chat and Cowork unified stop being separate role capabilities.

3. **Check Chat on every role, including old ones.** All custom roles have Chat enabled by default, even roles that predate the capability. It is off only where someone toggled it off while editing the role.

4. **Note who will gain access.** A member with Chat in any role will have unified Claude, the experience that combines chat and Cowork, including its agentic capabilities. Having turned off "Chat and Cowork unified" or "Code execution and file creation" won't prevent this.

5. **Decide who must stay off unified Claude.** Remove Chat from all of that member's custom roles. The member loses chat access entirely as a result.

6. **Set narrower limits for everyone else.** Roles can still restrict connectors, scheduled tasks, Computer access, and Claude in Chrome. The last of these is the browser extension through which Claude browses and acts on web pages on the user's behalf, and its capability grants access to that extension.